Night-shift staff at a veterinary clinic have complained that the bright white screens of their Lovable-built app are hard on the eyes. Daniel, who maintains it, wants a darker look added, and he wants to see what changed in the code before anything goes live.

The Lovable plugin for Claude Code handles this with `/lovable:iterate`, the command for projects that already exist. Daniel runs it with a request such as "add dark mode to my project", and the command sends that change request to his Lovable project. It then shows unified diffs, a format that lists removed and added lines together, for him to review. From there he has two paths: continue refining with further requests, or publish. Publishing to a public URL requires his confirmation first.